JSON that comes back from Claude Haiku 5.5 without a needed tool having been called is a risk of running that model with `disabled` thinking. Consider a shipping quote service that asks for JSON output and supplies its own rate tool: with thinking off, the model may pass over the call it requires. For Claude API requests that mix JSON output and your own tools, use adaptive thinking.